Saving a folder is one way to give Claude Code a plugin without going through a marketplace. Put a plugin directory that includes `.claude-plugin/plugin.json` into your own `~/.claude/skills/` or into a project's `.claude/skills/`. Its on or off state comes from `defaultEnabled` in the manifest, and a `true` or `false` for the plugin's id in a settings file takes priority over that default. The id for a plugin found in either location is `<name>@skills-dir`.